Someone on the Free plan who wants to try a 5.6 model in the Claude apps can use Claude Sonnet 5.6, according to Anthropic's changelog. A paid plan widens the choice. Paid plans cover both the Claude apps and Claude Code, and in each of them the available 5.6 models are Claude Opus 5.6 and Claude Sonnet 5.6.